**Timeline: how the Claude Fable launch video was edited**

According to Anthropic's Thariq Shihipar, writing in "A field guide to Claude Fable 5: Finding your unknowns" (July 6, 2026), the launch video for Fable was edited end-to-end using Claude Code. Video editing was a new domain for him, and he describes himself as "by no means an expert." His account runs in this order.

**First: checking accuracy.** Shihipar began from what he already knew, which was that Claude could use code to edit videos and to transcribe them. He was not sure the result would be accurate enough. He asked Claude to explain how transcription like Whisper worked, and whether ffmpeg would let him accurately cut out things like ums or large pauses.

**Next: testing feasibility.** He wanted Claude to create a UI timed with the words he was saying, but he did not know if that was possible. To find out, he had Claude create a prototype video using Remotion and a transcription.

**Then: a first attempt at color.** The video looked a bit muted. Shihipar knew this was the result of color grading, though he did not really know what color grading was. His first pass was to try to get Claude to produce a few variations for him to pick from.

**Finally: a change of approach.** He realized that he did not know what "good" looked like in color grading. Instead of picking among options, he asked Claude to teach him about color grading so that he could discover his unknowns, his term for the gaps between what he gives Claude and what the work actually requires.